**Steering a desktop browser session in Claude Cowork**

A Claude Cowork session that was started on desktop and involves browser use, where Claude drives a browser for the task, can be steered from web or mobile. The condition is that the Claude Desktop app stays open on the computer. Cowork on web and mobile is available on Pro, Max, Ultra, and Team plans (beta on Team), and on Enterprise when an owner enables it.